**`labelId` and `effect`**

Each item in `sensitivityLabels`, on the `microsoft365` entry of `managedMcpServers` in Claude Desktop on 3P (third-party), has two required strings. `labelId` is the Purview label's GUID, not its name. `effect` has a single value, `block`, under which the connector refuses to read or change files and email carrying the label. Parent labels do not cover their sublabels, so every sublabel needs its own item.

```json
{
  "sensitivityLabels": [
    { "labelId": "<label-guid>", "effect": "block" }
  ]
}
```